**Recommendations phase of `complete-review.md`**

`complete-review.md`, an example Claude Code plugin command in the plugin-dev plugin's command-development skill (anthropics/claude-plugins-official), ends with a fifth phase for recommendations. It asks for action items in three priorities: critical issues that must be fixed, important improvements that should be fixed and nice-to-have enhancements that could be fixed. Every item is to carry specific file locations and suggested changes.

```markdown
**Phase 5: Recommendations**
Generate prioritized action items:
1. Critical issues (must fix)
2. Important improvements (should fix)
3. Nice-to-have enhancements (could fix)

Include specific file locations and suggested changes for each item.
```